An engineering director has just seen a strong score from re-running old incidents through her team's Claude-based triage playbooks. She wants to know whether that score is enough to say the on-call setup is working.

Anthropic's On-Call Kit, a reference implementation in the oncall-kit GitHub repository, says other numbers matter more. Its replay evaluation document, `eval/replay.md`, grades playbooks by replaying resolved incidents, but it also defines three standing operational metrics that outrank the replay score. They are on-call health, a rubber-stamp fraction, and a "bad change escaped" counter.

These three rank higher because they judge the on-call system as a whole, not any single diagnosis. All three are tracked weekly. The director should therefore read the weekly trends in these metrics first and treat the replay score as the narrower measure.